State, county and private child welfare agencies run complex processes, and some of them partner with a technology company to streamline that work. The goal of those partnerships is to modernize how agencies support children and families so that every child can have a family. The company in question is Binti, which Anthropic's customer case study lists as small in size and located in North America.